The package `@anthropic-ai/sdk` is the TypeScript SDK for the Claude API. It is added to a project with npm, and its default export is imported under the name `Anthropic`. That class is the client: an instance of it exposes calls such as `client.messages.create`, which sends a message request to a Claude model.

```bash
npm install @anthropic-ai/sdk
```

```typescript
import Anthropic from "@anthropic-ai/sdk";

const client = new Anthropic();
```